**Do I need to learn special commands for the Canva plugin in Claude?**

No. Once the Canva plugin for Claude is installed, you describe what you want in plain language. The plugin's marketplace listing suggests prompts such as these:

- "Check this Canva design against my brand kit"
- "Bulk create designs from this spreadsheet using my brand template"
- "Edit the headline text in my Canva design"
- "Give me feedback on this design's visual hierarchy"

Two conditions apply. The plugin requires connecting to the Canva MCP server, and the bulk-create prompt relies on a skill that needs a Canva Enterprise plan.